`turn.start` is a mod hook in Claude Code that, since version 2.1.299, hears the turns of subagents and teammates as well as those of the main loop. A mod tells them apart by `e.agentId`, which is absent on the main loop. The release also changed `claude plugin test` in two ways. In `ui.render` trees, each mod's Box or Text root now carries a field naming the mod, and exact-tree assertions must include it:

```
part: { plugin }
```

A call to a mod's served `$` method also fails if it has not answered within ten seconds, as it does in a session.